After launching a new MCP server, a site reliability engineer notices GET and DELETE requests in the access log, along with headers that her code never reads. They come from clients built for earlier protocol versions, which her team doesn't plan to support.

A server that supports only revision 2026-07-28 of the Model Context Protocol (MCP) Streamable HTTP transport SHOULD handle that traffic in three ways. HTTP GET or DELETE to the MCP endpoint gets `405 Method Not Allowed`. An `Mcp-Session-Id` header on a request is ignored, and the server neither mints session IDs nor echoes them back. A `Last-Event-ID` header is ignored too, because streams are not resumable in this revision. She adds a `405` rule for the two methods and confirms that neither header influences a response.